The mock data in anthropics/agent-sdk-workshop, the hands-on workshop repo for the Python Claude Agent SDK, describes only fictional companies, people and services. Mock data here means the static JSON kept in the repo that backs every tool the workshop agents use. The rule is part of the repo's hygiene and covers all of that data, so the JSON written for a newly added breakout exercise uses made-up names as well.